Up to five Premium seats on the Claude Team plan, free for one year, is a benefit restricted to companies that are new to Team. Anthropic's Claude changelog listed it on October 6, 2026, next to API credit, partner offers, and office hours. The companies that can get it are members of Claude Startups, the program whose benefits were expanded on that date.